**Editing and exporting a mockup drafted by Claude Code**

PNG and PDF are the two formats for exporting an artboard from a mockup that Claude Code drafted. Before exporting, you can adjust the design by hand: use a desktop browser, pick an element on any artboard, and modify it. There is no save step, because changes are stored automatically. This applies to the Claude Design artifact, a canvas of artboards on claude.ai, that the `/design` command publishes in Claude Code v2.1.265 or later, in sessions where artifacts and the Design template are available.